A creative technologist is preparing a virtual talk show on Zoom and wants her app to place guests and artwork in a custom layout. She has found the drawing calls but still needs the pair that opens and closes the view she draws in.

That pair belongs to the Layers APIs of the Zoom Apps SDK (`@zoom/appssdk`), the same category that holds drawing methods such as `drawParticipant` and `drawImage`. The API reference in the Zoom plugin for Claude lists them as:

```javascript
await zoomSdk.runRenderingContext({ view: 'immersive' }); // or 'camera'
await zoomSdk.closeRenderingContext();
```

`runRenderingContext` takes an options object with a `view`, which is either `'immersive'` or `'camera'`. She picks one of those two strings when starting. `closeRenderingContext()` is called with no arguments, so she does not repeat the view name when the show ends.